Schema compilation is a step that the Claude API performs on JSON outputs requests, the structured outputs feature configured through `output_config.format`. The API compiles the supplied schema first, and Claude runs after that. Because the step sits ahead of the model's work, it can add latency to the request when the schema is a large one.